**`force=True` and `REFRESH_MARGIN_SECONDS` in `refresh_connection()`**

`force=True` makes `refresh_connection()` renew a customer's access token even when it isn't close to expiry. The function comes from Anthropic's Python sample for Claude Platform Linked billing (OAuth in beta), runs from your schedule, and returns the current access token with its expiry in Unix seconds. Without `force`, it hands back the stored token while more than `REFRESH_MARGIN_SECONDS` (600, or 10 minutes) remain.

```python
REFRESH_MARGIN_SECONDS = 600

def refresh_connection(connection_id: str, *, force: bool = False) -> tuple[str, int]:
    ...
    if not force and tokens.expires_at - time.time() > REFRESH_MARGIN_SECONDS:
        return tokens.access_token, tokens.expires_at
```

`tokens` is the stored record for that connection.